**Chat and Cowork unified** is the name that the new unified Claude experience carries on Claude Team plans, under Organization settings > Capabilities. An Owner or Primary Owner turns it on for the whole organization, and users who don't see the change right away should refresh the Claude app. The setting brings chat and Cowork together on web, desktop, and mobile. Every chat begins the same way. When a task needs to run code or work with files, Claude carries that chat into a Cowork cloud session, an Anthropic-managed cloud environment, and returns the finished work for review.